**Q: Where does the exit ticket go in an ELA lesson plan built with Anthropic's lesson-planning skill, and how long is it?**

It closes the Lesson Sequence, the part of the plan that lists the lesson's phases. The ELA reference of the `k12-lesson-plan-creation` skill, in the GitHub repository anthropics/k12-teacher-skills, makes the exit ticket the last phase. Its content is registered under `shared` in `lesson.json` and pulled in beneath that phase's header with this reference:

```
from_shared:exit_ticket
```

The ticket is a single item. The skill directs Claude to aim that item at the hardest inference or application the lesson's standard requires.